Each time a skier complains about a removed trail report, the developer of a ski-conditions app tweaks the Claude API moderation prompt by instinct. Nobody knows whether those edits help overall.

A deployed Claude content moderation system should be evaluated continuously, with regular tracking of metrics such as precision and recall. Precision is the share of flagged reports that truly broke the rules. Recall is the share of rule-breaking reports that were flagged. Moderation is a classification problem, so classification measures of this kind apply to it.

The developer can label a sample of trail reports by hand, compare the labels with Claude's verdicts on a regular schedule, and record both numbers. The results then guide iterative refinement of three things: the moderation prompts, the keywords and the assessment criteria. Measuring again after each change shows whether it reduced wrongful removals, missed violations or neither.